`scim2` is the Zoom classic OAuth scope described as "Call Zoom SCIM2 API" in the classic scopes reference of the Zoom plugin's oauth skill (anthropics/knowledge-work-plugins). It is associated with eleven APIs. Six act on users: create, get, list, update, deactivate and delete. Five act on groups: create, get, list, update and delete. Deactivation appears only among the user operations.